**Catching a mistyped MCP tunnel domain**

A wrong domain in a Claude Enterprise MCP tunnel deployment needs a person to catch it. An Owner (Owner or Primary Owner) opens the tunnel's page in claude.ai and checks its **Tunnel ID** and **Domain**, which look like `tnl_01...` and `abc123.tunnel.anthropic.com`, against the deployment's file: `values.yaml` with Helm, or `.env` with Docker Compose. The manual comparison matters because an incorrect domain goes unnoticed by the stack's setup component.